**Q: Am I right that a name is all I need to start a review with the portfolio-rebalance-review skill in Claude for Financial Advisors?**

Yes. The client or household name is the only required input for that skill in Anthropic's plugin. Three other inputs are optional. You can say which accounts to include. You can supply the model portfolio or the IPS (investment policy statement) targets if they are not on file. You can also say whether you want analysis only or a full rebalance prep. The name still has to resolve to the right household, so the skill has Claude confirm which household is meant before it pulls any data.